**Q: I marked one of my skills with `disable-model-invocation`. What does Claude Code do when Claude tries to invoke that skill anyway?**

The attempt is refused, and Claude Code 2.1.222 improved that refusal. From that version, when Claude tries to invoke a skill with `disable-model-invocation`, the refusal tells Claude to ask you, the user, to run the skill. The instruction is to make that request instead of replicating the skill's workflow, that is, instead of carrying out the same steps without invoking the skill.